**Can I skip the continuation and just resend the original request?**

*I'd rather get a fresh answer from the fallback model than stitch onto Claude's partial output. The refusal has `fallback_has_prefill_claim` set to `true`. Does that force me to continue?*

Usually not. In the fallback credit beta, when `stop_details.fallback_has_prefill_claim` is `true`, the unchanged request redeems the token too. The exception is a refusal that came after server or MCP tools ran. There the unchanged request doesn't redeem, and a retry that fails to continue after server tools ran reports the reason `continuation_only`, which you fix by adding the refused `content`.

Write your check defensively. On some cloud platforms, `fallback_has_prefill_claim` can be missing even though `fallback_credit_token` has a value, so an absent field doesn't mean that there is no token.